**Worked example: from tool arguments to `Mcp-Param` headers**

A Model Context Protocol (MCP) client on the Streamable HTTP transport (protocol version 2026-07-28) calls a tool whose `inputSchema` has four properties annotated with `x-mcp-header`, which names the header each value is mirrored into:

```json
"properties": {
  "region": { "type": "string", "x-mcp-header": "Region" },
  "greeting": { "type": "string", "x-mcp-header": "Greeting" },
  "text": { "type": "string", "x-mcp-header": "Text" },
  "val": { "type": "string", "x-mcp-header": "Val" }
}
```

For `tools/call`, the client MUST extract standard header values from the body (such as `method`, `params.name`, `params.uri`) and add `Mcp-Method` and, if applicable, `Mcp-Name`. It then reads each annotated property at its exact path, skips the header when nothing is there, encodes the value and appends `Mcp-Param-{Name}: {Value}`.

RFC 9110 admits only visible ASCII (0x21-0x7E), space (0x20) and horizontal tab (0x09) in field values. Anything unsafe as plain ASCII MUST go out as Base64 of its UTF-8 form, wrapped in `=?base64?` and `?=`.

- `region` is `"us-west1"`, which is plain ASCII and needs no change.
- `greeting` is `"Hello, 世界"`, whose non-ASCII characters force encoding.
- `text` is `" padded "`, and its leading and trailing spaces force encoding.
- `val` is `"=?base64?literal?="`. It is plain ASCII, but it starts and ends like the sentinel, so the client MUST encode it to avoid ambiguity.

```text
Mcp-Param-Region: us-west1
Mcp-Param-Greeting: =?base64?SGVsbG8sIOS4lueVjA==?=
Mcp-Param-Text: =?base64?IHBhZGRlZCA=?=
Mcp-Param-Val: =?base64?PT9iYXNlNjQ/bGl0ZXJhbD89?=
```

A second call passes only `text`, set to `"line1\nline2"`. The newline is a control character, so the single parameter header is `Mcp-Param-Text: =?base64?bGluZTEKbGluZTI=?=`.